**`ANTHROPIC_API_KEY` and other credentials in a Linked billing sandbox**

`ANTHROPIC_API_KEY`, `ANTHROPIC_AUTH_TOKEN`, Claude Code's `CLAUDE_CODE_OAUTH_TOKEN` environment variable, and Claude Code's `apiKeyHelper` setting can each take precedence over a configuration profile. That matters in a sandbox where an agent is meant to read a Linked billing customer's OAuth access token from a profile (Claude Platform OAuth, beta). Unset all four there, along with any other credential, since this list is not exhaustive.